**Review checklist for a draft S&P Global Sales/BD tear sheet**

These checks follow `sales-bd.md`, the reference file for the Sales / Business Development tear sheet, a client-meeting briefing built by the tear-sheet skill in the partner-built S&P Global plugin (anthropics/financial-services).

**Working files.** The reference tells Claude to write each query's results immediately, so four files should exist.

```
/tmp/tear-sheet/company-profile.txt   (Query 1, profile)
/tmp/tear-sheet/financials.csv        (Query 1, raw financials)
/tmp/tear-sheet/earnings.txt          (Query 2, strategy and earnings)
/tmp/tear-sheet/relationships.txt     (Query 3, relationships and news)
```

**Company Header**
- It forms a single horizontal band at the top, with the company name large and bold.
- HQ, industry or sector, and employees are listed.
- Latest annual revenue is rounded to the nearest $B or $M.
- FY revenue guidance, such as "6–8% organic growth", is present if earnings data offered it.
- One headline metric appears, for instance adjusted EPS (earnings per share) or EBITDA margin.
- Ticker and exchange, market cap, and FY EPS or EPS guidance appear only if the company is public.
- Enterprise value and beta are absent, because sales readers don't need them.
- Guidance and EPS were taken from `earnings.txt`, the Query 2 file; the header was not built from `company-profile.txt` alone.

**Company Overview**
- A person outside finance can follow every sentence.
- Investor jargon is gone: "sells" replaces "monetizes", and "yearly revenue" replaces "top-line CAGR".

**Strategic Priorities & Management Commentary**
- There are 3-5 labeled themes, each backed by data points.
- The text does not recap earnings, and no bullet is reused from the equity research tear sheet.
- Each bullet says what the company cares about right now and gives the evidence, so a rep can align the pitch with what the CEO is talking about.